**MCP servers process each request on its own**

A Model Context Protocol (MCP) server on version `2026-07-28` draws no conclusions from earlier requests, because MCP is a stateless protocol and every request is complete in itself. The client therefore sends the protocol version and the relevant capabilities (supported features and operations) each time. Unless configured otherwise, it should include its identity too. All three go in the request's `_meta` field:

```json
"_meta": {
  "io.modelcontextprotocol/protocolVersion": "2026-07-28",
  "io.modelcontextprotocol/clientInfo": {
    "name": "example-client",
    "version": "1.0.0"
  },
  "io.modelcontextprotocol/clientCapabilities": {
    "elicitation": {}
  }
}
```